At a manufacturing firm, the office network lets developer laptops reach the company's model relay server but blocks direct outbound connections to Anthropic. Lena's Claude Code session answers prompts normally, yet fast mode reports a connectivity error. She files a ticket blaming the relay.

The relay, an LLM gateway, isn't the cause. Two Claude Code checks call `api.anthropic.com` directly even when inference goes through a gateway: the fast mode availability check and the WebFetch domain safety check. On a network that blocks direct egress to that host, fast mode can report a connectivity error while inference through the gateway keeps working, which is exactly Lena's mix of symptoms.

The administrator who picks up the ticket looks at the network's egress rule for `api.anthropic.com` rather than the gateway's routes, since these two checks don't pass through the gateway.